Highlighter in hand, Farah goes through a prototype that sends many Claude helpers across her ferry-booking codebase, marking what to keep before real workloads arrive. The prototype is Claude Platform's Python orchestration mode example, a session-level switch that makes the model fan work out to parallel subagents by default.

Four patterns carry over to a production harness unchanged:

- mode reminders, sent as mid-conversation system messages on the models and platforms that support them
- standing consent, written into the orchestration tool's description so the model runs workflows without asking first
- journaling
- the verification wave, a second round of subagents that tries to refute each result

Her rework belongs in the execution substrate around those patterns. A production harness typically adds sandboxed orchestration scripts, durable journaling in place of the local JSON file, and budget enforcement across the whole session.